To start a Claude Code terminal session from a URL, with the working directory already chosen and the prompt already typed, use a deep link, which is a `claude-cli://` URL. The session appears in a fresh terminal window. Pre-filling is as far as the link goes: the text waits in the prompt box, and the person who clicked must press Enter to send it.